**What to bring before building a browser or desktop agent**

Installing Anthropic's Python or TypeScript SDK doesn't give Claude anything to click on. You supply the environment, meaning the browser or the desktop. You also supply the driver that operates it, either a provider's or your own. Any URL policy for checking `navigate` calls is yours to write as well. None of these four pieces comes bundled with the SDK's browser toolset or computer toolset, both of which are in beta.